**Q: Some of my Claude artifacts have a "Share" button, but one shows "Publish." My coworker's shows "Share & copy link." Is something broken?**

Nothing is broken. Those two are legacy artifacts, made in a chat, and they have their own sharing controls in place of the "Share" flow that other Claude artifacts use. The control you see depends on the plan. On Free, Pro, Max, and Ultra plans, a legacy artifact shows "Publish." On Team and Enterprise plans, it shows "Share & copy link."

The two behave differently. "Publish" creates a public link that anyone can view without a Claude account, while a "Share & copy link" link opens only for users in the organization.